**Which warning an unauthorized `gh` token triggers, by Claude Code version**

An organization enforces SAML single sign-on, your GitHub CLI token hasn't been authorized for it, and you pick one of its repositories in Claude Code's `/install-github-app` wizard. The text you see depends on the version. Claude Code v2.1.273 and later names the cause with `Single sign-on authorization needed`. Versions earlier than v2.1.273 reported this situation under a different warning, `Admin permissions required`.